A veterinary-supply catalog writer serves business clients through Claude on Amazon Bedrock's `bedrock-runtime` endpoint in two AWS regions. Its developer wants AWS itself to refuse any model that would store requests or responses.

The retention mode `none` does that, as part of offering zero data retention (ZDR) to end customers. Read the current mode and write it down:

```bash
aws bedrock get-account-data-retention --region us-east-1
```

Then apply the change:

```bash
aws bedrock put-account-data-retention --mode none --region us-east-1
```

Both regions need this step, and it belongs only in accounts that have ZDR. Check models beforehand on `bedrock-mantle`: every model found must list `none` in `allowed_modes`. Leave the mode alone where the account or project serves Claude Fable, because `none` can block it, and contact the Anthropic account team. Ask that team first if the account or a project was set up for Enterprise Frontier Safeguards.